Yuki runs Claude Code sessions on her company's own Linux machines. She wants to swap a secret without downtime, hear about low memory, and find out why one machine has stopped asking for work.

Claude Code 2.1.347 added self-hosted runner features for all three. Secret rotation no longer needs a restart, because the orchestrator picks up a new secret from the file given by `--environment-secret-file`. For low memory on Linux, there is a log warning and two gauges in `/metrics`. For the silent machine, the health endpoint gained two fields, `connected` and `last_error`, which show why a runner isn't polling:

```
GET /healthz
```

Yuki writes the new secret into the file, adds the memory gauges to her dashboard, and reads those two fields on the idle runner.